eSentire, which runs Claude-powered investigations on its Atlas platform, handled nearly 10,000 escalated incidents across more than 1,400 customers in 12 months of production, according to Anthropic's case study. Of those, 31% were blocked before execution and 18% were attempted attacks that failed. Another 36% were identity compromises detected and remediated before attackers accessed business data. A further 14% were device compromises in which the security operations center (SOC) detected activity, isolated the host, and drove remediation.